Control Chrome, an extension in the Claude plugin marketplace, carries a notice about its relationship to Google. The notice reads: "This extension is not affiliated with or endorsed by Google." Although the extension lets Claude control Google Chrome's tabs, windows and navigation, its listing disclaims both an affiliation with Google and an endorsement from the company.